**Brand new to Claude Code plugins here. My teammate shared a marketplace, I added it, and she said to "switch on auto-update." Where is that?**

Open `/plugin` inside a Claude Code session, go to **Marketplaces**, select your teammate's marketplace, and turn on auto-update. From then on, Claude Code refreshes that marketplace and your installed plugins unattended after a session starts; this is called background auto-update. You have to do this yourself because a marketplace someone hosts starts with auto-update off, and your teammate can't change that from her `marketplace.json` catalog. The exception is when an admin has already enabled it for that marketplace in managed settings. You'll receive a new copy of a plugin only when its computed version changes.